Estimates from a moving company's Claude agent have become long and slow to arrive since the model upgrade. The agent looks up the same truck rates repeatedly and writes pages of working, yet the quotes are no more accurate than before.

The likely cause is over-specific instruction that someone added to compensate for an older model. Four forms come up often:

- the phrase "verify twice"
- the phrase "be maximally thorough"
- a mandatory step-by-step procedure
- a hand-rolled reasoning scratchpad, where the prompt tells the model to write out its reasoning in a set place

A newer Claude model follows such instructions to the letter. The result is extra tool rounds and extra writing, which the company pays for with no gain in accuracy.

To find these lines, run `/claude-api prompt-audit` in Claude Code. The command reads the project's prompts and request code and reports what was written for a different model.